When ten channels need identical @Claude configuration, the recommended approach is a single workspace agent scope rather than ten separate channel ones. A channel should get its own agent scope only when it really differs from the others, for instance by using a different default repo or needing an instruction specific to that channel. This preference for workspace-level shared config comes from the best practices of the `config-guide` skill, which ships in Anthropic's claude-tag-troubleshoot plugin for Claude Code.